Marta maintains a small plugin for her team's Claude Code setup, and a colleague reviewing her shell script flags a line that prints a file path straight from incoming data. She wonders why something so short could be a problem.

The hook-development skill in the plugin-dev plugin, part of the anthropics/claude-plugins-official repository, answers this directly. Hooks are scripts that run in response to Claude Code events, and the skill advises quoting every bash variable inside them, because an unquoted variable is an injection risk. It gives this comparison:

```bash
# GOOD: Quoted
echo "$file_path"
cd "$CLAUDE_PROJECT_DIR"

# BAD: Unquoted (injection risk)
echo $file_path
cd $CLAUDE_PROJECT_DIR
```

The fix for Marta is to wrap each variable in double quotes, including `$CLAUDE_PROJECT_DIR`, the environment variable that holds the project root path.